`log_keys` and the published key fingerprints table both give notice of a planned key rotation on the Access Transparency transparency log (beta, Compliance API). Anthropic adds any planned new key to the table at least 30 days before it signs its first checkpoint, the log's signed commitment to its entries. In a planned rotation, the `log_keys` array from `GET /v1/compliance/transparency_log/keys` also lists the key during that period. Retired keys remain listed, each with its service dates.